A subtitle-translation service runs on a Claude model that has just been deprecated. The developer wonders whether the suggested successor is mandatory, and whether swapping the ID on the final day would be enough.

The successor is not mandatory. Usage of a deprecated model can move to its recommended replacement or to another active model, one that is fully supported. All usage has to be migrated before the retirement date, because requests to a retired model fail; on the Claude API, the Messages API returns a 404 `not_found_error`.

A last-day swap leaves no time to measure quality. Anthropic suggests testing the application thoroughly with the new model well before the retirement date, to see how it performs on the developer's own tasks. Here that means running real subtitle files through each candidate early. Anthropic's migration guides give specific instructions for the latest models.